**Q: I've set up a few NetSuite integrations before and usually go hunting for an account ID first. For the Claude for Manufacturing plugin, I heard I can skip that. Is that right?**

Yes. The Claude for Manufacturing setup steps say the sign-in picks your account, so there is no account ID to enter. The documented step is to enable the Oracle NetSuite connector in Claude's connector settings.

Note that this connector is read and write, unlike the plugin's Infor M3 connection, from which the plugin only reads. The plugin's `known-systems.md` reference describes NetSuite's connector as a vendor-native read-write MCP and warns that NetSuite is heavily customized per account, so custom fields should be expected.